Half of a translation widget for ski resorts calls Amazon Bedrock's `InvokeModel`, and the newer half uses `Converse`. Neither goes through an Anthropic SDK client. Lucas wrote one helper that drops the resort's identifier into the same spot for both.

The identifier is a Claude Platform user profile ID, which attributes a request to an end customer, and the two operations want it in different places. With `InvokeModel`, `user_profile_id` sits at the top level of the body, next to the other fields:

```json
{"user_profile_id": "uprof_011CZkZCu8hGbp5mYRQgUmz9"}
```

With `Converse`, it is nested in the body's `additionalModelRequestFields` object:

```json
{"additionalModelRequestFields": {"user_profile_id": "uprof_011CZkZCu8hGbp5mYRQgUmz9"}}
```

Both snippets show only the ID portion of the body. The `anthropic-user-profile-id` header is no substitute, since Amazon Bedrock doesn't read it. The helper should also skip the ID for Claude Opus 4.1, where it can cause a `400`.